**Q: What is Matillion, and who uses it?**

Matillion is a large software company based in Europe. Its product is a data integration platform, which helps data teams build and manage pipelines for AI and analytics. According to Anthropic's Matillion customer case study, thousands of enterprises use the platform for insights, operational analytics and machine learning applications. The case study names three of them: Cisco, London Stock Exchange Group and Slack. Anthropic profiled the company as a Claude customer, covering both its Claude-powered assistant Maia and its developers' use of Claude Code.